The `path` field of a `github` entry in `strictKnownMarketplaces` is the thing to inspect when Claude Code's `/status` command lists a skill from your marketplace as ignored. This check relates to exempting plugin `allowed-tools` frontmatter from `allowManagedPermissionRulesOnly`. The entry's `path` has to match the path that the marketplace was added with, or both have to omit it. An entry with no `path` looks like this:

```json
{ "source": "github", "repo": "your-org/approved-plugins" }
```